Elena manages a dental supply shop and has a drafted job post on a report page. She wants to move it into another site without retyping it. The artifact style guide of Anthropic's Small Business plugin provides the copy block for text the owner is meant to paste elsewhere, such as an SEO fix, an email draft or a job post. It puts a button above the text:

```html
<div class="copy-block">
  <button class="copy-btn" onclick="copyBlock(this)">Copy</button>
  <pre>Add this to your homepage title tag: "Ridgeline Mechanical — Same-Day HVAC Repair, Denver Metro"</pre>
</div>
```

The button's `copyBlock` handler copies via the Clipboard API. Because the sandbox the page runs in can block that API, the component includes a manual-select fallback, which selects the text so Elena can copy it herself. The guide warns whoever builds the page: "test — do not assume it always works."